Sam carries the P1 pages for an event ticketing company, which means he is the person alerted about the most urgent escalations. On busy concert weekends he gets mentioned for incidents that the owning team already has in hand, and he has considered muting the channel.

A reply solves this without muting. Claude Tag mentions people only when its instructions say to, so the instructions are what to change. Whoever receives the P1 pages can reply under any of Claude's posts in the escalations channel and ask to be mentioned only when a decision is needed.

Sam picks one of Claude's posts and answers under it: "Mention me only when a decision is needed from me." He does not have to find the original triage instruction, and the team's setup for severities and owners is not part of his request.